**A grep tool in my agent sometimes returns enormous output. When is the right moment to cut it down?**

Before the first send. Apply the size limit while you build the `tool_result`, so the version the Claude API first sees is the version you keep replaying. Trimming or clearing it on the client afterward edits the history that preserved thinking checks for each replayed `thinking` block. The diagnosis is pattern `tool_results_rewritten`, kind `blocks_modified`, and the diff line looks like this:

```
messages[i] (user) content[j] (tool_result) changed at char N
```

A client-side prune has one permitted form: it happens only at a declared boundary, and it is a pure function of the growing history. For other later clearing, use server-side context editing (`clear_tool_uses_20250919`, beta `context-management-2025-06-27`).